**Estimating a Claude caching bill before choosing a lifetime**

A cost estimate for reusing a prompt prefix on the Claude API starts from the model's base input token price. Storing the prefix for five minutes adds 25 percent to that price, and storing it for an hour doubles it. Reading the prefix back is billed at a fraction of the base price, and the estimate must use the chosen model's own multiplier because it differs by model. These three rates are the prompt caching prices for 5-minute cache writes, 1-hour cache writes and cache hits.